**Curious about the internals: after I post results for my own tools in a turn where `web_fetch` was also requested, what does the Claude API do next?**

It takes three steps. Your `tool_result` blocks are attached to the assistant turn, which has stayed open. The API then runs the server tool it had deferred, and finally Claude continues generating.

For a server tool that Claude called directly, the next response has a predictable order. First comes the result block (`web_fetch_tool_result` for `web_fetch`), whose `tool_use_id` equals the `id` of the `server_tool_use` block in the previous response. Newly generated content follows, along with a fresh `stop_reason`. The original `server_tool_use` block is not repeated, so pair the two across responses by ID.